An engineering organization that has rolled out Claude Code often wants to know how its developers use the tool, how widely it has been adopted, and what impact it has on engineering velocity. Those questions are the purpose of the analytics dashboards that Claude Code offers. The dashboards report usage metrics, and the one for Claude for Teams and Claude for Enterprise plans can also track contribution metrics, meaning pull requests and lines of code shipped with Claude Code assistance.